**We use Claude Platform on AWS. Do I poll for environment work with the same bearer-token request as on api.anthropic.com?**

The AWS example differs. On Claude Platform on AWS, the beta Poll for Work request goes to a regional host, is signed with AWS SigV4, and names the workspace in a header:

```bash
curl https://aws-external-anthropic.$AWS_REGION.api.aws/v1/environments/$ENVIRONMENT_ID/work/poll \
    -H 'anthropic-version: 2026-10-21' \
    -H 'anthropic-beta: managed-agents-2026-04-01' \
    --aws-sigv4 "aws:amz:$AWS_REGION:aws-external-anthropic" \
    --user "$AWS_ACCESS_KEY_ID:$AWS_SECRET_ACCESS_KEY" \
    -H "x-amz-security-token: $AWS_SESSION_TOKEN" \
    -H "anthropic-workspace-id: $ANTHROPIC_AWS_WORKSPACE_ID"
```

Your access key pair goes in `--user`, the session token in `x-amz-security-token`, and the workspace ID in `anthropic-workspace-id`. The endpoint polls a self-hosted sandbox environment's work queue, and the environment worker in the SDKs and CLI calls it automatically, so manual requests aren't necessary.